A user who asks for colors or professional formatting in an Excel data pack is meant to receive a fixed set of backgrounds: light green/cream (RGB 226,239,218) behind blue text for input cells, white behind black text for calculated cells, light blue (RGB 217,225,242) behind black text for sub-headers and column headers, and dark blue (RGB 68,114,196) behind white text for section headers. Specified brand colors can replace these. Backgrounds are optional, with white or no fill as the default. This is the fill layer of the datapack-builder skill in Anthropic's Investment Banking plugin.